`anthropic-sdk-java`, the repository of the Anthropic Java SDK, contains beta classes and builders for Claude Managed Agents. Their names follow the pattern `BetaManagedAgents*`. To get to agents, Java code calls `beta()` on the client and then `agents()` on the result:

```java
client.beta().agents()
```

Method signatures for these beta bindings sit alongside the classes and builders at `https://github.com/anthropics/anthropic-sdk-java`.